**Q: What's baton-task for?**

`baton-task` is a skill in Baton, the plugin that preserves tasks, decisions and next steps between Claude Code sessions. Its instruction to Claude is to form the task before researching it or acting on it. That involves three things. Claude is to recognise the point at which a conversation has turned into a task or a decision. It is to read back what has already been done and decided. And it is to write down the goal together with a criterion that can be checked.